**Full Disk Access for the Claude Code iMessage channel**

Full Disk Access is the macOS permission that the Claude Code iMessage channel (in research preview) needs in order to read the Messages database. macOS normally prompts for it on the first read. If that prompt never shows, or you clicked Don't Allow, open **System Settings > Privacy & Security > Full Disk Access** and add your terminal by hand. When the permission is missing, the channel's server exits immediately with `authorization denied`.